**Checking when Security Center scanning was switched on or off**

An organization that wants a record of Claude Code Security Center scanning being enabled or disabled can find it in the Compliance API feed at `GET /v1/compliance/activities`. A value of `true` in the `enabled` field means Security Center is on after the change, and `false` means it is off. If the record includes the optional `environment_id`, that value points to the environment where security scanning runs. The activity type carrying these fields is `claude_code_security_center_config_updated`.